**What may vary between below, at and above tiers**

When one lesson is adapted for students below, at and above proficiency level, two kinds of content are allowed to change from worksheet to worksheet: scaffolding and extensions. The context and the core tasks stay the same for every group. This constraint governs the three tier entries in the `documents` array of `differentiation.json`, the file written by the `k12-lesson-differentiation` skill (GitHub repository anthropics/k12-teacher-skills), and the skill calls the rule behind it R6.